**Clearing out memory that came from claude.ai**

Getting rid of imported memory in Claude Desktop in third-party (3P) mode depends on where the notes live and on the app version. Notes that sit outside any project survive the undoing of an import and have to be deleted by the user. Project notes on versions before 20.24353.0 need deleting first, since they disappear from view once the import is gone. From 20.24353.0 on, a project's notes are deleted when the project is. The action that undoes the import is **Remove**, next to the entry under **Import history**, and it is irreversible.